To find out where a company still depends on its founder, imagine the founder gone for one week and see which work stops. A founder can run this test with Claude by first having it inventory each approval, decision and workflow that passes through them, then having it project the effect of a week's absence on each. Anything that stalls marks a place where the founder's involvement can still derail progress. Anthropic's Founder's Playbook for AI-native startups calls the inventory a bottleneck map and recommends it at the Scale stage.